**Q: I assume the example deployment-orchestrator agent talks to a single MCP server, the Kubernetes one. True?**

It uses three. Under its MCP Integration heading, the deployment-orchestrator agent in the sample `enterprise-devops` Claude Code plugin, from the plugin-structure skill of Anthropic's plugin-dev plugin, names these MCP servers and their jobs:

- `kubernetes`: deploy and manage containers
- `terraform`: provision infrastructure
- `github-actions`: trigger deployment pipelines

Kubernetes covers the container work, while infrastructure provisioning goes to `terraform` and pipeline triggers go to `github-actions`. All three names match the entries under `mcpServers` in the sample plugin's `.mcp.json` file, and the code for each server has its own folder in the plugin's `servers/` directory.